The growing conversation is what makes long agentic tasks on the Claude API expensive. On each turn the request carries the system prompt, the tool definitions and every turn that came before. Over a 40-turn task, the first turn is therefore sent 40 times. Since each added turn brings the whole history along again, the cost of the task rises with roughly the square of the number of turns, not in direct proportion to it.